**`project_ids[]` requirements at a glance**

`project_ids[]` on `GET /v1/compliance/apps/sessions/remote` (Claude Compliance API, Claude Enterprise) accepts 1–10 IDs of new-projects-experience projects, which List projects marks with `is_coordinated` set to `true`. Together they may hold up to 5,000 sessions. The request must cover exactly one organization and can't carry `user_ids[]`. With a key that reads several organizations, send the project's `organization_uuid` as the sole `organization_ids[]` value. Any violation returns a 400.

```bash
curl --fail-with-body -sS -G \
  "https://api.anthropic.com/v1/compliance/apps/sessions/remote" \
  -H "x-api-key: $ANTHROPIC_COMPLIANCE_ACCESS_KEY" \
  -H "anthropic-version: 2026-10-21" \
  --data-urlencode "organization_ids[]=91012d09-e48b-438e-a489-1bebfd8fa6f9" \
  --data-urlencode "project_ids[]=chan_01Hq7ZkXw3Tn5vB8mRc2LdPy"
```